A deleted or mismatched client secret is replaced by creating a fresh one for the same OAuth client, which happens at **APIs & Services → Credentials** in Google Cloud. The administrator then puts the new value in the **Client secret** field of the Google MCP server's entry. Users have a part as well, because they must repeat the sign-in to that server from **Plugins**. In Claude Desktop deployed on third-party inference, this procedure resolves the `invalid_client` error.